When Claude cannot run a report on its own each week, the honest substitute is a recurring block on the owner's calendar, for example 7am Monday with the reminder 'run the report pack', offered after a plain statement of the limit. If the runtime does support real scheduled tasks, Claude should create one and state its action and timing. Both instructions come from `shared/chain-seams.md`, the chain-seams guide in Anthropic's Small Business plugin.